To change a Claude for Legal plugin from project scope (one project) to user scope (all projects), a user runs `/plugin uninstall <plugin>` and then, from the home directory, `/plugin install <plugin>@claude-for-legal`. This reinstall is one of two remedies for a project-scoped plugin that cannot open a file stored outside the project folder; the other is moving the file into that folder. That situation is the most common cause of the plugin message "I can't read [file]".